**`mcp_oauth` sign-ins in the Activity Feed**

`mcp_oauth` is a kind of Claude Tag credential whose secret can be replaced by a sign-in. The Activity Feed reports that sign-in as two things: one credential was created, and another was deleted. This differs from an `oauth2_authorization_code` credential, whose sign-in records `ccr_agent_proxy_credential_rotated` and keeps the credential's `id`. Changes are recorded only while the Compliance API is on for the organization. The Claude Tag API is in beta, and access is limited to Claude Enterprise organizations.